**I've been through the obvious Zoom Windows Meeting SDK features like audio and chat. What are the less familiar ones, and what on earth is AAN?**

The Zoom plugin's controller list for SDK v6.7.2, in Anthropic's knowledge-work-plugins repository, labels `GetMeetingAANController()` as Auto Accept Notification. Alongside it, the list includes several other getters on `IMeetingService`, the meeting service. `GetMeetingRawArchivingController()` is for raw archiving, `GetMeetingReminderController()` for meeting reminders, and `GetMeetingRealNameAuthController()` for real name auth. Immersive view comes from `GetMeetingImmersiveController()`, documents from `GetMeetingDocsController()`, meeting indicators from `GetMeetingIndicatorController()`, and production studio from `GetMeetingProductionStudioController()`.